Searching exception text for the word "limit" is how a subtitle translation pipeline currently sorts its failed Claude calls. The Java developer wants to treat being rate limited differently from the service being overloaded, and string matching feels fragile.

The Claude Java SDK classifies errors for code to read. Catch `AnthropicServiceException`, from `com.anthropic.errors`, and call `.errorType()`. It reports values such as `RATE_LIMIT_ERROR` and `OVERLOADED_ERROR`, exactly the two cases the pipeline needs to separate.

```java
try {
    client.messages().create(params);
} catch (AnthropicServiceException e) {
    e.errorType().ifPresent(type ->
        System.out.println("Error type: " + type));
}
```

The return type is `Optional<ErrorType>`, not a bare `ErrorType`, so the value is unwrapped first, here with `.ifPresent(...)`. The pipeline's handling for each type goes inside that lambda, and it still needs a path for an exception whose `Optional` is empty.